Prompt caching in the Claude API can be broken by very small differences between requests. Three examples are a timestamp, a JSON key that appears in a different order, and a different tool in the `tools` list. Each of them changes the bytes of the rendered prompt prefix. Since the cache key is computed from those exact bytes, every `cache_control` breakpoint at or after the difference is invalidated.